# Starting Claude Code with every customization off

When Claude Code misbehaves and a hook, plugin, skill, MCP (Model Context Protocol) server or CLAUDE.md file might be responsible, starting with all of them switched off helps with troubleshooting. Claude Code 2.1.169, released on June 8, 2026, supplied two ways to launch like that. One was the environment variable `CLAUDE_CODE_SAFE_MODE`, and the other was the command-line flag `--safe-mode`.